Diego's MCP host has several long jobs running for an accounting user when a server asks the user a follow-up question. The dialog appears, but the app cannot say which job it came from, and Diego has been guessing from timestamps.

SEP-1686 (Tasks), the Model Context Protocol proposal created 2025-10-20, ties such messages to their task with a metadata key. Related messages, such as elicitations during task execution, are associated through `modelcontextprotocol.io/related-task` in `_meta`, regardless of the underlying request type:

```json
{
  "modelcontextprotocol.io/related-task": {
    "taskId": "786512e2-9e0d-44bd-8f29-789f320fe840"
  }
}
```

All requests, responses and notifications associated with a task MUST include this key, so Diego reads `taskId` from the incoming elicitation and labels the dialog with the matching job. This describes the experimental tasks feature in the `2025-11-25` specification; the current specification holds the authoritative requirements.